**Can I set the authorizer to `@v2` on the running release ahead of time?**

*Kubernetes, own authorization service instead of built-in roles, self-hosted Claude Managed Agents heading to 0.20.0. To shorten upgrade day I'd like to switch versions early.*

Don't, because the old release accepts only `@v1`. Release 0.20.0 is the reverse and doesn't start with `@v1`. The edit therefore belongs in the new release's settings alone, which is `server.config` on Kubernetes:

```text
old release:  auth.server/authorizer@v1
0.20.0:       auth.server/authorizer@v2
```

The work you can do early is on your service's side. If your authorization service or its proxy checks the `X-Cma-Extension-Interface` header, have it accept both versions before you upgrade your servers. Add the 0.20.0 action names to your rules and grants at that stage too.